An escape-room company already has a tunnel listed in the Claude Console, made last week by the owner. The contractor now provisioning a fresh host for the room-scheduling MCP server worries that she will end up with a duplicate.

For MCP tunnels on Claude Platform (research preview), the `TUNNEL_ID` variable decides this. The setup component, run as the `setup` service in Docker Compose, creates a tunnel when the variable is unset. Given a `tnl_...` ID from the Console, it attaches to that tunnel instead. She copies the owner's ID and exports it:

```bash
export TUNNEL_ID=tnl_...
docker compose run --rm setup
```

Automatic creation is available only with programmatic access, where setup authenticates through Workload Identity Federation. If she were provisioning manually, there would be no choice to make, since manual provisioning always begins with a tunnel created in the Console.